One new hire at Dev's accounting firm gets kicked out of Claude for Intune right after every sign-in. Dev administers Microsoft Intune for the firm, which uses this managed version of Claude for iOS on its Enterprise plan. The most common explanation is that no app-protection policy applies to the employee, so Dev starts there and checks six things:

1. An iOS/iPadOS app-protection policy contains the custom app `com.anthropic.claudeforintune`.
2. That policy is assigned to a user group the new hire belongs to.
3. Neither an excluded group nor an assignment filter leaves her out.
4. The policy covers all device types and isn't limited to Intune-managed devices.
5. She holds a Microsoft Intune license.
6. About 30 minutes have gone by since Dev's last change.

He also confirms Microsoft Entra admin consent, the less common cause, since fixing one problem can reveal the other.